**Q: A fellow Owner told me to scroll down to the "Connectors & tools" section on a plugin's page in Claude's Organization settings. My page has tabs. Am I missing information?**

No, you're seeing the same information in a different form. In a Claude Team or Enterprise organization, a plugin or skill's page takes one of two forms, depending on where you opened it. Opened from the **Inventory** tab of **Plugins & skills**, the page is divided into sections such as **Connectors & tools** and **Version history**. Opened from the **Plugins** page, it puts that information on tabs. Since you see tabs, look through them for what the item connects to and for its versions.